### Limiting one expensive thread

*One thread in my multiagent session does most of the spending. I'd like $2 for it and $8 for the rest. Where's the thread-level setting?*

There isn't one. A multiagent session in Claude Managed Agents (beta) has a single budget, the hard dollar cap set at session creation, and all of its threads draw on it. Per-thread caps aren't offered, so your closest option is one $10 session budget (`"amount": "1000"`, in cents).

Threads also don't stop in unison. Each pauses independently as the shared cap is reached, so you may see one thread paused at `budget_reached` while another is still completing the request it had in flight.